Anyone expecting to launch a pre-built worker with an environment key will need another plan on Claude Models on Google Cloud (Anthropic managed). Neither the pre-built workers nor the environment-key steps apply, `ant beta:worker` isn't supported, and self-hosted workers are code the developer writes. MCP tunnels are absent too. The feature these limits concern, Managed Agents, does work on the platform, through its beta SDK clients such as `AnthropicGoogleCloud` in Python and TypeScript.